**Questions and answers on the equity-research earnings command**

*In what order does the command work?*
The earnings command in the equity-research plugin of Anthropic's anthropics/financial-services repository sets out four steps for Claude: gather information, verify timeliness, load the earnings analysis skill, and deliver output.

*What does a user need to provide?*
Claude is told to read the input for a company name or ticker and a quarter, written for example as Q3 2024 or Q2 FY25. When these are not given, it is to ask the user which company and which quarter to analyze.

*Which skill builds the report?*
The command calls for `skill: "earnings-analysis"`. That step spans collecting data, analyzing beats and misses against consensus, analyzing key metrics, generating charts and creating the report.

*How long is the report, and how is it divided?*
It should run 8-12 pages and 3,000-5,000 words. A summary with rating and price target takes page 1. Detailed results analysis fills pages 2-3, key metrics and guidance pages 4-5, the updated investment thesis pages 6-7, and valuation and estimates pages 8-10. A sources section with clickable hyperlinks comes last.

*What separates the thesis pages from the valuation pages?*
The thesis update explains what has changed, sets out risks and catalysts, and gives the investment recommendation. The valuation pages justify the price target and run scenario analysis.

*Is the valuation model updated every time?*
No. The report structure calls for an updated DCF (discounted cash flow) or comps (comparable-company analysis) on the condition that the update is material.